**When a top-level `SKILL.md` counts toward the manifest**

`SKILL.md` at the top level of an upload to the Claude Enterprise Plugins API adds to the plugin manifest on one condition: its frontmatter declares plugin components under a manifest key, such as `commands` or `mcpServers`. The server then merges those keys and the frontmatter's `description`, `version`, and `license`. `hooks` are excluded and stay with the skill. Where `.claude-plugin/plugin.json` sets the same value, `plugin.json` wins.